A Streamable HTTP request whose JSON-RPC body contains `"params": {"name": "foo"}` but whose headers never repeat that name is refused by the MCP server. The required response is status 400 with the `HeaderMismatch` code, numbered `-32020` in the current Model Context Protocol specification and `-32001` in the original proposal. Proxies and load balancers are permitted to return a 400 themselves, without being obliged to. The missing header is `Mcp-Name`, which SEP-2243 (created 2026-02-04) requires for `tools/call`, `resources/read` and `prompts/get`.